A sports-league stats bot has two plugins written by different people. One adds a version name for remote tool access, the other adds a newer one, and once both are enabled every request fails with a 400.

The feature involved is the MCP connector (beta), which lets the Claude Messages API call tools on remote Model Context Protocol servers. A beta header turns it on, and there are three versions to choose from, each beginning with `mcp-client`:

- `mcp-client-2025-11-20`
- `mcp-client-2026-09-15`
- `mcp-client-2026-11-21`

Each name activates a different connector version, so a request carries a single one, and it has to be a version that the platform in use accepts. The bot's failure has a defined cause: `mcp-client-2026-11-21` alongside any other `mcp-client` header produces a 400 error. The fix is to set the version in one place and remove it from both plugins. Beta headers for unrelated features can stay.